`Trigger`, on the Anthropic Go SDK's `BetaClearToolUses20250919EditParam`, is a union field. That edit clears old tool results as part of the Claude API's context editing, under the beta `context-management-2025-06-27`. Because of the union, an input-token trigger cannot be assigned directly. A pointer to `anthropic.BetaInputTokensTriggerParam` goes into `OfInputTokens` on the wrapper struct, as in this 30000-token example:

```go
Trigger: anthropic.BetaClearToolUses20250919EditTriggerUnionParam{
    OfInputTokens: &anthropic.BetaInputTokensTriggerParam{Value: 30000},
},
```